**`version` and `updated_at` on a Managed Agents agent**

`version` is the current version of a Managed Agents agent, given as an int32 number. It starts at 1 and increments when the agent is modified. `updated_at` is a string timestamp in RFC 3339 format (`date-time`). Both are top-level fields of the `BetaManagedAgentsAgent` object that the Claude API returns from Create Agent, `POST /v1/agents`, a beta endpoint that requires `managed-agents-2026-04-01` in the `anthropic-beta` header.